A comment on an issue, a pull request or a post in a discussion falls under the conduct rules of Anthropic's K-12 teacher skills project, and so does a message in any other communication channel associated with it. The rules also follow a person into public spaces, on the condition that the person is representing the project there. This reach over all project spaces and public representation is set in the "Scope" part of the anthropics/k12-teacher-skills Code of Conduct on GitHub.